**Q: Is there a way to get my own PR reviewed and fixed locally, from Claude Code on my machine?**

Yes. In Claude Code, run this command:

```
/ship
```

It gives you a review and fixes locally, on one of your own pull requests. That differs from the Claude Ship agents (Code Review, PR Steward, and Claude Approvals), which an Owner or a member with the Claude Ship Admin permission sets up for the team's GitHub repositories on a Team or Enterprise plan. The `/ship` command is also switched off separately: after an organization turns off the three agents, `/ship` stays on, as does the `/steward` command.